**Estimating the cost of your own PDF**

Two PDFs with equal page counts can use different numbers of tokens in the Claude API, since the total also depends on how much text is extracted. A developer who wants a cost estimate for one particular report, rather than the typical range of 1,500–3,000 text tokens per page, can turn to Claude's token counting feature for that document.